# Code review: a script that collects RBAC Group shares of a Plugin

The script below calls List Plugin Shares in the Claude Plugins API (Claude Enterprise organizations only, excluding those with HIPAA readiness enabled) to see which RBAC Groups a member-owned Plugin is shared with.

```bash
curl "https://api.anthropic.com/v1/organizations/plugins/$PLUGIN_ID/shares?limit=500" \
    -H 'anthropic-version: 2026-10-21' \
    -H "Authorization: Bearer $ANTHROPIC_API_KEY" \
  | jq '.data[] | select(.target.type == "rbac_group")'
```

**`limit=500` is out of range.** The parameter runs from 1 to 100 and defaults to 20.

**Later pages are ignored.** The response has two top-level fields: `data`, an array of PluginShare objects, and `next_page`, which is a string or null. The script has to resend a non-null `next_page` token as the `page` parameter (2048 characters at most) until the token is null.

**The filter belongs in the request.** The `target_type` query parameter restricts results to one kind of target: `organization` for every member, `rbac_group` for one RBAC Group, or `organization_member` for one member.

**Request count matters.** The limit is 300 requests per minute for the organization the key was created in, or for the parent organization when the key has none of its own. All Plugins API `GET` and validation requests draw on the same allowance, so large filtered pages leave more room for other jobs.

The corrected first request:

```bash
curl "https://api.anthropic.com/v1/organizations/plugins/$PLUGIN_ID/shares?limit=100&target_type=rbac_group" \
    -H 'anthropic-version: 2026-10-21' \
    -H "Authorization: Bearer $ANTHROPIC_API_KEY"
```

Each item in `data` carries `type` (always `plugin_share`), a `granted_at` date-time, `plugin_id`, and `target`, the object that says who the Plugin is shared with.